`dispatcher.retentionDays` comes with a release caveat on Kubernetes deployments of self-hosted Claude Managed Agents. An operator whose server doesn't run the latest release should check whether this setting can delete files during a pause. That check is separate from the setting's usual rule, under which its days restart from zero only if the dispatcher recorded the pause. A session's `/workspace` files can also be copied from the running pod or from a read-only mount of `workspace-<sandbox-name>`.